Denying a caller access to one workspace on Claude Platform on AWS takes an IAM (identity and access management) policy that names the Amazon Resource Name, or ARN, of that workspace, and a grant is written the same way. Don't assume the policy also fences in Claude Console use, because IAM checks are skipped on some Console pages and a session there takes in the whole organization. For API calls, the workspace being requested is the one named in the `anthropic-workspace-id` header.